"Playbook monitor settings" is the last heading in the practice profile that the cold-start interview writes for Anthropic's commercial-legal plugin (claude-for-legal repository). It contains two values:

```
pattern_threshold: 5
lookback_months: 12
```

The profile advises increasing the threshold if deal volume is high and the team wants fewer, more confident proposals. It advises decreasing the threshold if the team wants earlier signals.